The Virtual Agent Knowledge Base Sync Pipeline, a six-step typical flow in the partner-built Zoom plugin for Claude in anthropics/knowledge-work-plugins, ends with two upkeep steps. Step five is to reconcile stale entries and monitor sync errors. Step six is to re-run the sync on the release cadence. Both follow the step that upserts articles, tags and categories into the Zoom Virtual Agent knowledge base.